**Making bypass mode reachable in Claude Code without starting in it**

Some users want to begin a Claude Code session in a mode such as `default` yet be able to switch to `bypassPermissions`, which skips permission prompts, by pressing `Shift+Tab`. Launching with `--allow-dangerously-skip-permissions` puts that mode into the cycle:

```bash
claude --permission-mode default --allow-dangerously-skip-permissions
```

Be aware that merely having the mode available weakens plan mode in an interactive terminal session. Before any plan has your approval, most of the commands and edits Claude tries there can execute unprompted.